Message Batches, Models, Admin, Compliance, and Usage and Cost are five API endpoints that are not available for Claude on Amazon Bedrock's `bedrock-runtime` endpoint. The Messages API is supported there, but that support does not extend to these five. `bedrock-runtime` is the Bedrock endpoint that offers the `InvokeModel` and `Converse` APIs.